An engineer at a company that sells an AI coding assistant to game studios inherits a stale spreadsheet listing which studio's data goes into which cloud storage. A new studio is signing up, and nobody remembers what already exists.

The company offers Enterprise Frontier Safeguards (EFS) to its customers, so this is EFS bucket lookup and setup work. For such a platform, that work includes finding buckets, reusing a linked workspace, and reviewing the setup files.

Who holds each bucket decides later duties. When the platform holds a studio's bucket, the platform's team reviews the Safety Cases. A studio holding its own bucket reviews its own Safety Cases, and the platform can't respond to those. If a bucket fails its daily check, Anthropic usually emails the platform's organization rather than the customer, so the platform tells the studio that holds it. The email alone shouldn't be relied on.